**Q: Fields for a Claude `tool_result` block? And does it link back by tool name?**

It links by ID, not by name. A `tool_result` block is how your code reports a tool's output to Claude in an agentic loop, and Anthropic's Python tutorial fills in three keys:

```python
{
    "type": "tool_result",
    "tool_use_id": tool_use.id,
    "content": json.dumps(result),
}
```

`"type"` is the literal string `"tool_result"`. `"tool_use_id"` repeats the `id` of the `tool_use` block (Claude's request for the tool, held here in the variable `tool_use`) that this result answers. `"content"` carries whatever the tool produced. In the tutorial `result` is a Python dict, so it gets turned into a JSON string with `json.dumps(result)`, which needs `import json` at the top of the file.